The Final Quality Checklist is a list of checks in the pitch-deck skill, which fills investment banking PowerPoint templates with data and is published in Anthropic's anthropics/financial-services repository. It is to be verified before the populated template is delivered. Its items fall under five headings, in this order: Data Accuracy, Content Mapping, Formatting, Template Compliance and Final Step.